How much do timings wobble when nothing has been touched? The developer of an expense-categorizing agent on the Claude API has never checked, so she can't say whether her new version's slightly shorter wait means anything.

The answer comes from running the current, unchanged setup twice on the eval, the task set that scores the agent's answers. The gap between those two runs is the noise. A comparison needs enough repeats for that gap to show, and any difference that falls inside it is reported as "can't tell".

Repeats are billed, and her budget may not cover them across the whole eval. In that case she can use a slice of the eval and repeat on that. The slice comes with a condition: she reports the outcome as a direction, such as "faster", and does not present it as a number.